Ravi, who teaches an evening programming course, shows students one logging function shared across several moments in a Claude Code agent's run. It reads `tool_name` every time, and a student asks how the function can know what kind of input it was given.

The Python Agent SDK answers through `HookInput`, the type of a hook callback's first argument. It is a discriminated union of per-event input types, including `PreToolUseHookInput`, `PostToolUseHookInput`, `UserPromptSubmitHookInput` and `PermissionRequestHookInput`. The actual type depends on the `hook_event_name` field, so the function checks that field before it reads event-specific keys:

```python
def describe(input: HookInput) -> str:
    if input["hook_event_name"] == "PreToolUse":
        return f"about to run {input['tool_name']}"
    if input["hook_event_name"] == "PostToolUse":
        return f"finished {input['tool_name']}"
    return input["hook_event_name"]
```